Listing the hosts an agent needs and disabling its web search tool sound like related jobs, but Rust code for Claude Managed Agents (beta) handles them on different objects. Web search and web fetch are per-tool settings, so they go into the agent's toolset with `.add_config(...)`. Network access is an environment setting, which means it goes to `.networking(...)` on `BetaCloudConfigParams`.

```rust
let toolset = BetaManagedAgentsAgentToolset20260401Params::new()
    .add_config(BetaManagedAgentsWebSearchToolConfigParams::new().enabled(false));

let network = BetaLimitedNetworkParams::new(); // list hosts in .allowed_hosts([...])
let params = EnvironmentCreateParams::new("my-dev-env")
    .config(BetaCloudConfigParams::new().networking(network));
```